# Decision guide: which control stops which browser threat?

Use this guide when hardening the browser toolset in the Anthropic Python or TypeScript SDK (beta) for a supported model such as `claude-sonnet-5-6`. Three controls are in play: the URL policy (your function that vets `navigate` URLs), request interception in your driver, and egress rules (network limits on the container).

**A redirect or clicked link leads to `169.254.169.254` or a private range.** Choose egress rules on the container. A URL policy doesn't prevent this, and egress rules can block link-local addresses, including that cloud metadata address, as well as private ones.

**The destination is `localhost` or `127.0.0.1`.** A click or redirect can reach loopback despite the policy. Don't count on rules enforced outside the container, because they can't block it.

**The URL starts with `file:` or `javascript:`.** Refuse the scheme yourself. The first opens files on the browser host for Claude to read. The second runs script in the current page, and switching off `javascript_exec` doesn't prevent that. Egress rules are no help against either.

**A form submits, or a page makes its own requests.** Use interception. Only the driver sees these, along with clicked links and redirects.

**A hostname or URL came from page content.** Assume an attacker may have picked it, and parse it as the browser would instead of splitting the string.

**You are considering shipping the sample allowlist policy unchanged.** Don't. It isn't production grade, and you are responsible for making a policy ready for production. That work covers driver-visible traffic, attacker-chosen input, browser-accurate parsing, schemes, and egress rules for whatever URL checks can't see.